athletedata, a plugin in the Claude marketplace, names fourteen apps that it connects: Garmin, WHOOP, Oura, COROS, Polar, Suunto, Apple Health, Withings, Hevy, intervals.icu, TrainingPeaks, Wahoo, Zwift and MyFitnessPal. Its listing adds that 30+ more apps are connected as well, and says the plugin gives Claude one place to read a user's training and act on it.